**Tracking work the agent started on the side**

An architect's office uses a Claude Managed Agents (beta) session that kicks off long background jobs while the conversation continues. Femi, their developer, wants one row per job in a status table, but he guesses at when to add and close rows by scanning the agent's messages.

Those jobs are workflow runs: background work that the session's agent starts. The session event stream, `GET /v1/sessions/{session_id}/events/stream`, marks both ends of each run. The created event, `BetaManagedAgentsWorkflowRunCreatedEvent`, is emitted once per run, before the run's other `workflow_run.*` events. The `workflow_run.status_ended` event is also emitted once per run, as the last of them.

Femi can add the row on the created event and close it on `workflow_run.status_ended`, knowing that no more `workflow_run.*` events will follow for that run.